# Design note: a small, additive extension framework for MCP

**Context.** Before SEP-2133 (Extensions, Standards Track, created 2025-01-21), the Model Context Protocol (MCP) had no guidance on how extensions, meaning optional capabilities beyond the core protocol, should be proposed or adopted. The proposal reached Final status. It is preserved as the accepted design, while the current MCP specification states the authoritative requirements.

**Guiding stance.** The design aims to begin with a relatively simple mechanism so that people can build and propose extensions in a structured way. It puts its effort into clear governance ahead of implementation details, and it expects to be adjusted as experience accumulates. Schema advertisement, dependencies and profiles were left unspecified and may be added later.

**Review path.** Official extensions, the ones maintained by MCP maintainers, do not require core maintainer review. Review is delegated so that extensions can evolve autonomously. Core maintainer review was already a long process, often lasting months, and routing extensions through it would have created a bottleneck.

**Effect on the core protocol.** The framework only adds to MCP, so the framework itself brings no backwards compatibility concerns for the core specification. That statement covers the framework and does not extend to every extension built on it, because a particular extension may have compatibility concerns of its own.

**Effect on existing extensions.** Two official extensions predated the design's acceptance: ext-apps and ext-auth. SEP-2133 describes itself as consistent with both, since they already followed its patterns for capability negotiation and for extension identifiers, the `{vendor-prefix}/{extension-name}` strings that name each extension.